An unexplained SIGKILL (exit 137) from a freshly downloaded Python can come from quarantine flags, corporate endpoint tooling or OS security policy blocking the binary. For that reason a new interpreter should be tested with `python3.12 --version` before it is relied on. Downloading is the last resort. When `python3` falls outside 3.12/3.13, the first step is to see what is already installed, using `which -a python3`, `uv python list` and `pyenv versions`, and to choose the qualifying one that needs the fewest workarounds. Claude Code receives these instructions in Anthropic's `rightmodel/TAU_BENCH_SETUP.md`, the τ-bench setup guide.